**Q: We usually wait ages for customers to answer clarifications. How does the RFQ-to-quote flow in Claude for Manufacturing cope with that gap?**

It is built around the wait. According to the plugin's `customer-inquiry-intake` skill, the chain from RFQ (request for quote) to quote does not run in one sitting. The skill's steps 1–6 happen on arrival, and then work pauses while the customer's answers are pending. The skill describes that pause as often lasting days and as usually the longest single stretch in quote turnaround.

Claude is told to treat the inquiry as resumable state, not one pass. When answers come in, they re-enter at step 2, which is extraction, and the bid/no-bid recommendation is re-scored on the fuller picture.